Imagine messaging Claude from your phone about a project, getting the reply in that same Telegram, Discord, or iMessage conversation, and having the work done on your computer with your actual files. Claude Code supports this as long as your local session stays open. The terminal displays the inbound message, the tool call, and a confirmation such as "sent", while the reply text appears only on the chat platform. This two-way pattern is the chat bridge use of Claude Code channels, a research preview feature that you opt into per session with `--channels`.